**Q: BigQuery connector is added in Claude Tag. Anything else to install, or is that it?**

Add a plugin that covers BigQuery as well. The Claude Tag BigQuery connector gives Claude a way to reach BigQuery's HTTP API, and the plugin is what tells Claude how to form and run queries. If you skip the plugin, Claude can still reach the API, but it has to work out the shape of the requests on its own. You add the plugin on the **Skills and plugins** tab of the Claude Tag admin settings, at `https://claude.ai/admin-settings/claude-tag?access=plugins`.